# Troubleshooting: common points of confusion in the Claude Agent SDK Resume Generator demo

These entries cover the Resume Generator, an npm-run demo built on the Claude Agent SDK that lives in `resume-generator` within the `anthropics/claude-agent-sdk-demos` repository.

**"How do I tell it whose resume to write?"**
The name goes on the command line. Dependencies are installed first, and then the name follows `npm start` as an argument:

```bash
npm install
npm start "Person Name"
```

**"The run finished, but I can't find the resume."**
Look in `agent/custom_scripts/`. The demo saves its output as `agent/custom_scripts/resume.docx`, so the file to search for is `resume.docx`.

**"It is producing JavaScript, and I expected a Word document."**
That is the intended behavior. The demo creates the resume by generating a JavaScript file that builds the document with the `docx` library. It then executes that script, and the execution step is what yields the `.docx` file. The script is a stage on the way to the resume.

**"I gave it only a name. Where did the details come from?"**
They came from web search. The demo researches the person online, drawing on LinkedIn, company pages, news and GitHub. To check a line in the resume against its likely origin, those four kinds of sources are the places to look.